Choosing between terminal and browser for a multiagent Claude Managed Agents session depends on thread coverage, since messaging, interrupting, and approving or denying tool calls are possible in either. The terminal view of `ant beta:sessions connect` (`ant` CLI version 1.32.0 or newer) is enough if the primary thread has what you need: it carries the messages between the session's agent and the agents receiving delegated work. To follow all threads, open the browser viewer by adding `--web`:

```bash
ant beta:sessions connect sesn_011CZkZAtmR3yMPDzynEDxu7 --web
```